# Panther and Claude: A Briefing

Panther is a security monitoring platform for the cloud. Anthropic's case study profiles it as a small North American cybersecurity company that uses the Claude Platform, with AWS as its partner. Panther launched AI capabilities powered by Claude in Amazon Bedrock, the AWS service through which Panther's customers reach Claude models. The integration lets security teams apply Claude's reasoning directly to their detection and response workflows.

**Reported results.** Two figures headline the case study. Automated triage, meaning the sorting and assessment of incoming alerts, reduces alert fatigue by up to 70%. Alert triage and response times become up to 60% faster. The detailed lists in the case study state both numbers as upper bounds.

**What customers can do.** Working with Anthropic and AWS, Panther enables its customers to:

- create trusted, tailored security alerts with low latency
- normalize and centralize logs in a security data lake
- identify and prioritize critical security signals through AI analysis
- decrease mean time to resolution for security incidents

**How the agent helps analysts.** According to the case study, Panther's AI agent recognizes patterns that analysts might miss. It also removes the mental cost of context switching that analysts pay when they pivot between tools. The case study says this leaves security teams free to concentrate on strategic threat hunting and incident response.